**Getting an eval set before changing a multi-agent system**

A subagent is removed under Anthropic's single-agent-loop-kit only when eval numbers show that its replacement holds, so a team needs an eval set (scored tasks) first. The kit's opening move is to find the evals that already exist, fill the gaps and score the current system, and it builds an eval with a team that has none. For constructing a new eval set or adapting one, the kit's `single-agent-loop` skill names the command `/claude-api build-eval`.